**Question:** My agent loop is built directly on the Messages API. Where do I pass `max_list_cost` so the platform cuts it off at $5?

**Answer:** There's nowhere to pass it, because session budgets are not available on the Messages API. They belong to Claude Managed Agents (beta), where a budget is a hard cap in US dollars, written in cents (`"500"` is $5), on a single session and enforced by the platform.

The Messages API feature to use instead is task budgets, and they behave differently. A task budget is denominated in tokens and is advisory: the model uses it to self-regulate within one agentic loop. If what you need is a platform-enforced dollar ceiling, that is what a Managed Agents session budget provides.